**Questions and answers: ToolUniverse in Claude for healthcare organizations**

*What can a healthcare organization do with the integration?*
The ToolUniverse desktop extension in the Claude Desktop App can power precision medicine initiatives and facilitate pharmacogenomics research. It can support the design and optimization of clinical trials, including patient selection, and improve strategies for patient stratification. It can also help extract prognostic and predictive biomarkers from multimodal healthcare datasets.

*Which sources cover genomic and health data?*
Five are listed in this group. ClinVar relates genetic variation to disease. The GWAS Catalog collects genome-wide association studies. GTEx reports tissue-specific gene expression. OMIM is Online Mendelian Inheritance in Man, and TCGA provides cancer genomics data.

*Where does information on trials and approved drugs come from?*
Clinical trial information comes from ClinicalTrials.gov. FDA databases supply drug approvals, drug prescribing information, adverse events, drug indications and contraindications, and drug interactions.

*Are there sources for the chemistry of drugs as well?*
Yes. DrugBank is a database of drugs and their targets, PubChem records chemical structures with their biological activities, and ChEMBL lists bioactive drug-like small molecules.

*Does ToolUniverse own or vouch for this data?*
It does neither. According to its disclaimer, ToolUniverse provides access to third-party scientific databases and services and serves only as an integration platform. All copyrights and intellectual property rights remain with the original sources and owners. ToolUniverse bears no responsibility for the accuracy, completeness or continued availability of these external resources.